**Q: If both retries with the token fail and I resend without it, do I still get the cheaper rate somehow?**

You don't. Fallback credit, a beta on Claude Platform (header `fallback-credit-2026-07-01`), applies cache read prices to a retry on another model when that retry sends the refusal's token. Resending with no token gives up the credit, and the request goes through at the normal price.

This step comes last in the recovery order, after continuing the partial response with the token and resending the original request with the token. Its purpose is to get the user an answer once those attempts have returned 400 errors. Leave it out if the refused response shows that server tools ran, since they would run again.